The project plan at a construction-bidding platform has a line that reads "set up storage for the safeguards rollout," and nobody can estimate it. Some general contractors may want to bring their own encryption key and cloud storage, while others may rely on the platform's.

The estimate depends on a decision that comes before setup. To offer Enterprise Frontier Safeguards (EFS) to customers on Claude Platform, a company first chooses a path: who holds the encryption key and who holds the storage bucket. Two later steps depend on that choice, namely step 3 (connect the bucket) and step 4 (create the workspace that has EFS on).

If every contractor holds its own key and bucket, the platform skips steps 3 and 4 entirely. The skip applies only when all customers are on that path. If some contractors are not, the platform carries out both steps.